A person who sees a model in Claude.ai but cannot find it in Word may be running into either of two filters. One is curation: only the Claude models that work best for Office tasks are offered in the Microsoft 365 add-ins. The other is permission, because the organization's model access settings hide any model that the person's role does not allow. Both filters shape the model list in Claude for Word, which is part of Claude for M365, unless the add-in connects through a third-party platform whose own models and admin configuration then apply.